**Deleting a Managed Agents session resource on Google Cloud (Anthropic managed): do I use my Anthropic API key like on api.anthropic.com?**

Anthropic's example for that platform uses a Google Cloud access token from `gcloud` as the Bearer token, and the URL is different too:

```bash
curl https://claude.googleapis.com/v1/projects/$ANTHROPIC_GOOGLE_CLOUD_PROJECT/locations/global/workspaces/$ANTHROPIC_GOOGLE_CLOUD_WORKSPACE_ID/invoke/v1/sessions/$SESSION_ID/resources/$RESOURCE_ID \
    -X DELETE \
    -H 'anthropic-version: 2026-10-21' \
    -H 'anthropic-beta: managed-agents-2026-04-01' \
    -H "Authorization: Bearer $(gcloud auth application-default print-access-token)"
```

The host is `claude.googleapis.com`. The path holds your project, the `global` location and your workspace ID, followed by `/invoke` and then the usual path of the beta Delete Session Resource endpoint, `/v1/sessions/$SESSION_ID/resources/$RESOURCE_ID`. The version and beta headers match those used on the direct Claude API.